`structuredContent` is the field of a Model Context Protocol (MCP) tool result that holds structured JSON. Under SEP-2106, created on 2026-01-06 and now Final, it accepts any JSON value that the tool's `outputSchema` validates, where `outputSchema` is the JSON Schema describing the tool's output. It is no longer limited to an object. SEP-2106 is kept as a historical record, so the current MCP specification and changelog remain the authoritative statement of the rule.